`gcloud run deploy` with a `--service-account` value completes the Google-side preparation for Claude API Workload Identity Federation (WIF) on Cloud Run:

```bash
gcloud run deploy my-service \
  --service-account inference-worker@my-project.iam.gserviceaccount.com
```

One step suffices because Google automatically issues identity tokens to any workload that has an attached service account. Cloud Functions, App Engine, and Compute Engine (GCE) follow the same principle: attach a dedicated service account to the service or instance. The account should be user-managed and not the Compute Engine default.